**Annotated script: branching on a tool result inside the container**

The Python below illustrates the kind of code that runs in the sandboxed container during programmatic tool calling on the Claude API. In this feature Claude writes the script, and the script calls the developer's tools as functions. It requires the code execution tool, version `code_execution_20260120` or later. Here `query_database` is a custom tool that allows a code execution caller and returns rows as JSON.

```python
import asyncio
import json

west, east = await asyncio.gather(
    query_database({"sql": "<sql>"}),
    query_database({"sql": "<sql>"}),
)
west_rows, east_rows = json.loads(west), json.loads(east)

if len(west_rows) > len(east_rows):
    rows = json.loads(await query_database({"sql": "<sql>"}))
    print(len(rows))
```

**The `gather` call.** Such tools are exposed as async functions, so the two regional queries can run in parallel. Each call passes a single dict of arguments.

**The bare `await`.** The script awaits tool functions at the top level.

**The `json.loads` calls.** A tool function returns a string, namely the text of the `tool_result` that the developer sent back. Parsing turns it into rows.

**The `if` statement.** This is conditional logic, a decision based on an intermediate result. It is one of three situations where the feature is particularly useful. The others are large data processing, where results are filtered or aggregated before reaching Claude's context, and multistep workflows, where tools run serially or in a loop without sampling Claude in between.

**The pauses.** When a tool function is called, execution stops, the API returns a `tool_use` block, and the script resumes after the developer supplies the result. A script can mix multiple calls with preprocessing and post-processing. Claude gets the final output when all execution ends and then continues the task.